An insurance brokerage's policy assistant reuses a long handbook in every request and used to get steady cache hits. Since the team enabled reasoning, hits have dropped. One attempted fix, marking the reasoning itself for caching, produced this 400 error:

```text
messages.{i}.content.{j}.thinking.cache_control: Extra inputs are not permitted
```

Thinking interacts with prompt caching on Claude Platform. When thinking is used, certain things invalidate the prompt cache. Anthropic's Thinking context and caching reference covers what does, and it is the place to compare against the team's requests when hits disappear.

The error has its own cause. A cache breakpoint, set with `cache_control`, can't sit on a `thinking` block. The developer puts `cache_control` on a later block instead, and the thinking before that block is cached along with it.